An engineer at a catering company has a clean recording of a coworker placing a supply order. Now a manager wants to run that task again, and the engineer is unsure what to send to Claude.

Anthropic's "Best practices for computer and browser use with Claude" (May 13, 2026) calls this step, constructing the playback prompt, "the most important piece" of its demonstration pattern, in which a recorded task is fed back to Claude as context. When a user triggers a saved workflow, the message to Claude contains three things: the user's intent, a context block explaining the demonstration format, and the recorded screenshots.

The context block is needed because the recording and the live screen will not always match. It tells Claude how to interpret the annotated screenshots, which mark each click, and how to adapt when the live UI differs. The guidance applies to the Claude 4.6 family and Opus 4.7.